Kenji, a mobile developer in Osaka, speaks his prompts to Claude Code in Japanese. Most of them go out as soon as he presses `Space` the second time, but a one-word reply just sits in the input. He wonders whether something is broken.

This is how tap mode works in Claude Code CLI voice dictation, the mode where one tap starts recording and a second tap stops it. After the second tap, Claude Code inserts the transcript and checks its length. With three words or more, it submits the prompt automatically. With fewer, the text is inserted but not submitted, so an accidental tap does not send a stray word. The threshold also counts individual words in Japanese transcripts, so Kenji's short answer fell below it, and he sends it himself.

Dictation requires a Claude.ai account and a local microphone.